**Enabling every skill without a wildcard**

A wildcard-form name does not turn on all skills in the Claude Agent SDK for TypeScript. Release 0.3.221 made such names fail with a clear error, and it did the same for malformed names that contain delimiters or control characters. To enable every skill, pass the string `'all'` to the `skills` option.

```ts
const options = { skills: 'all' };
```